Priya maintains internal tooling for a small robotics team, and her colleagues keep telling her that being asked about every harmless lookup slows them down. She wants calls that only read information to go ahead, while everything else still reaches a human.

An entry in the claude.com changelog, filed under the Plugins feature, announced the capability she needs. A Claude Code mod can now see when a tool reports its call as read-only. Because of that, a hook in the mod, meaning code attached to one of the mod's events, can let read-only calls through and ask a person about the rest. The distinction rests on what the tool reports: the mod sees the read-only signal when the tool itself describes the call that way. In practice Priya would write this logic in a hook for the mod's `tool.check` event.